The recommendation is the closing part of choosing results in a measured latency search, the staged weighing of many speed changes to a Claude API workload on an eval. Of the two results (fastest at no more than today's cost per task, fastest within the cost limit), one is recommended, along with a statement of what would change that choice. It is advice and does not settle the matter. The user makes the decision and is free to select some other configuration, meaning another model, effort and thinking setting.